**"Reconnect extension" in `/chrome` is useless. I pick it and the browser tools stay dead. Is the option just broken?**

On older releases, for a failed connection, it was. In Claude Code versions before v2.1.290, selecting "Reconnect extension" from the `/chrome` menu did not restart a connection to the Claude in Chrome extension once that connection had failed. Find out which version you run:

```bash
claude --version
```

A number lower than 2.1.290 means you should update Claude Code rather than keep selecting the menu item. After the update, "Reconnect extension" is the step to use when browser tools stop working following a period of inactivity.